Freelancing for three clients means that a developer's laptop holds several Anthropic sign-ins and stray environment variables. For a pottery studio's class-booking assistant, he runs a checklist before each apply to confirm which identity is in effect, and he would like to stop relying on it.

The Anthropic Terraform provider lets a configuration on the Claude API commit to one credential. Setting `profile` in the provider block makes the configuration always use the named profile, which is a saved credential such as one created by `ant auth login`. The block then disregards every other credential in the environment, including an exported `ANTHROPIC_API_KEY` or `ANTHROPIC_AUTH_TOKEN`.

```hcl
provider "anthropic" {
  organization_id = var.organization_id
  profile         = "pottery"
}
```

Only the profile's name goes in the block. A key or token doesn't belong there, since whatever is written in the block also lands in plan files.